**Briefing: barriers to deploying AI agents**

*Subject.* The 2026 State of AI Agents Report, a guide on claude.com, asked respondents which challenges their organization had encountered so far, or anticipated encountering, in deploying AI agents. The percentages therefore mix experienced and expected problems.

*The leading three.* Integration with existing systems came first, cited by 46% of respondents. Cost of implementation followed at 43%, and data access or data quality at 42%.

*The rest of the list.* Security or compliance concerns drew 40%, employee resistance or training needs 39%, and lack of internal expertise or skills 35%. An unclear return on investment (ROI) or business case was cited least often, by 20%.

*Where smaller companies differ.* Startups and small and mid-sized businesses (SMBs) were significantly more likely to struggle with what the report calls the human side of adoption. Of these respondents, 51% named employee resistance or training needs, against 38% of mid-market companies and 36% of enterprises.

*The report's advice.* It describes the barriers as predictable and addressable, though the right strategy depends on an organization's size and maturity. Enterprises are told to prioritize technical integration and data infrastructure work upfront, and to treat AI deployment "as a systems challenge, not just a software purchase." For organizations in every segment, the report predicts that those addressing the technical and change management dimensions simultaneously will see faster time-to-value than those focused on technology alone.